A zip archive is the format in which the Claude API delivers the content of a skill version. To obtain it, a client sends a GET request that gives the skill's ID and the version and ends in `/content`:

```
GET /v1/skills/{skill_id}/versions/{version}/content
```

This route belongs to the beta Skills API, where it is named Download Skill Version Content.